**I only know our Jira project key. How do I get from that to the sprint that's running now, and to the board's column setup?**

Start with the board. In the Jira Agile API, `GET /rest/agile/1.0/board` lists boards and filters by `projectKeyOrId`, `type` (`scrum`, `kanban` or `simple`) and `name`. With a board's ID, `GET /rest/agile/1.0/board/{id}/sprint` lists its sprints, and the `state` parameter takes `active`, `future` or `closed`.

```
GET /rest/agile/1.0/board?projectKeyOrId=PROJ&type=scrum
GET /rest/agile/1.0/board/{id}/sprint?state=active
```

For the setup, the jira-api skill in Anthropic's claude-tag-plugins repository lists `GET /rest/agile/1.0/board/{id}/configuration`. That call returns the board's column mapping, estimation field, swimlanes and filter.